Tidiness caused the trouble in a wedding seating planner built on the Claude API. The app tells the model how long the session has run, and on every turn it deletes the old timestamps from the history so that only the current one remains. Since then, prompt caching has stopped paying off.

The cache depends on the earlier part of the conversation, the cached prefix, still matching what was sent before. Removing or updating an old reading rewrites that content and breaks the match.

The fix is to append only. Each new elapsed-time reading, shown against any limit, goes after the newest user message, and every earlier reading stays exactly as sent, stale or not. A new message is the preferred form: a mid-conversation system message where the model accepts one. Otherwise the reading goes at the end of the newest user message.